The cloud administrator at a crossword-app studio can spare one half-hour slot this week, and the developer needs to use it to link a Google Cloud bucket to Claude. The feature involved is customer-owned storage in Enterprise Frontier Safeguards (EFS, in beta), which keeps a workspace's Sealed Safety Data in a bucket in your own cloud account.

That slot is best spent on policy review. Before anyone applies the Terraform setup file from the Claude Console, the Google Cloud organization's policies have to permit two separate things. The file must be able to create its resources, and it must be able to give Anthropic access to the bucket.

Timing matters in a short meeting. A policy edit can need as long as 15 minutes to take effect, so the developer schedules the edits for the first few minutes and the apply for the end.